A research engineer named Tobias runs long literature-review agents through a third-party provider, on a model with a 1M context window. After an update, he notices that his conversations get condensed well before the window is full.

The cause is auto-compact, the automatic compaction of a long conversation. Version 0.3.334 of the Claude Agent SDK for TypeScript changed auto-compact's per-model default to near 400K on most current 1M models. At that release the change was still rolling out, but it was already on with third-party providers, which is why Tobias saw it right away.

To keep 1M, he sets that model's `autoCompactWindow` under `modelSettings`. The value belongs to a model, so he sets it for each 1M model on which he wants the full window.